**Replacing the quarterly survey**

Once a quarter, a university IT manager emails departments a spreadsheet asking which AI tool connectors staff have installed. Half the rows come back blank, and the rest are stale by the time she reads them.

The connectors are local Model Context Protocol (MCP) servers, which users list in the configuration file of their MCP client, the application that launches them. Those client configuration files live in known locations on each platform, so her endpoint management tooling can collect them from managed machines.

Collected continuously, the files give a live answer to "who is running what, at which version, from which source." The protocol itself cannot provide this, since MCP cannot inventory processes on machines it does not manage. The inventory also pays off in an incident: when a widely used server turns out to be vulnerable, it is how she finds every instance.